Annual billing is one of the billing options for the Claude Pro plan, and it is the option that saves money. A Pro subscriber who currently pays month by month can switch the same subscription to annual billing and pay less for it. The change is made from Settings > Billing, where the annual price is shown for review before the subscriber confirms. Time left on the current monthly subscription is not lost, because it is credited to the invoice for the new annual plan.